Costs are climbing at a genealogy site that has Claude summarize transcribed family letters one call at a time. Members see the summaries days later in a digest email, so nothing depends on an instant reply. The developer wonders whether a cheaper route would reduce only the cost of the long letters going in, or the summaries coming out as well.

The Message Batches API, which accepts many Messages requests together and processes them asynchronously, halves both. Its discount is 50 percent off standard API prices on all usage: input tokens, output tokens, and any special tokens.

The trade is waiting time. Most batches finish in under 1 hour, but one might take up to 24 hours or expire. The site can gather the letters into a batch of up to 100,000 requests or 256 MB, poll until processing ends, and retrieve the results.